A podcast-production tool builds show notes from guests' white papers. Some arrive as links, some as uploads, and a few get reused across episodes. The developer wants a hosting option that won't force rewriting all three paths into one. For PDF support, three platforms fit: the Claude API, Claude Platform on AWS, and Claude Models on Google Cloud (Anthropic managed). The feature is stable on each, and none of them lists a restriction on PDF source type, meaning how a `document` block supplies the file (URL, base64 data or Files API `file_id`). Names matter here. Amazon Bedrock and Claude Models on Google Cloud (Google managed) are separate offerings limited to base64 sources. Also, an organization admin can turn off PDFs by URL in the Claude Console, which would block the link path.